Developers looking for official code for Zoom Realtime Media Streams (RTMS) can pick a GitHub repository by need. A JavaScript SDK quickstart is in `zoom/rtms-quickstart-js`, and its Python counterpart is in `zoom/rtms-quickstart-py`. C++ developers have an SDK in `zoom/rtms-sdk-cpp`. RTMSManager, boilerplates and AI samples live in `zoom/rtms-samples`. For the main SDK, the repository is `zoom/rtms`. These five make up the official samples table of the Zoom plugin's `zoom-rtms` skill (anthropics/knowledge-work-plugins).